A contractor copies a working cost-report script from a client that runs Claude Enterprise and tries to reuse it for another client, a ski-rental booking site whose Claude API access lives in a Claude Console organization. The script targets the cost and usage endpoints of the Claude Enterprise Analytics API.

It can't be carried over. Those endpoints take an Analytics API key and are available to Claude Enterprise (claude.ai) organizations, but not to Claude Console organizations. They are also legacy endpoints.

The booking site has two APIs open to it, both called with an Admin API key (`sk-ant-admin01-...`) or another Admin API credential. One is the legacy Usage and Cost API. The other is the Usage and Cost Analytics API, which is in beta and is the choice for new integrations. It also serves Claude Enterprise organizations, which call it with an Analytics API key.